**Prompt engineering interactive tutorial**

Prompt engineering interactive tutorial is the second course in the order suggested by Anthropic's GitHub repository anthropics/courses. The README describes it as "a comprehensive step-by-step guide to key prompting techniques." It also exists as an AWS Workshop version, which the README links at this address:

https://catalog.us-east-1.prod.workshops.aws/workshops/0644c9e9-5b82-45f2-8835-3b5aa30b1848/en-US